Copying saved transcripts into an unrelated account, or trimming and rewriting old turns before resending them, are two practices to reexamine before adopting the current Fable. Its thinking blocks function only in the producing account or a linked one. The check on edited history is also enforced for all accounts, unlike on Claude Fable 5.1. The model in question is Claude Fable 5.2 (`claude-fable-5-2`), and Claude Mythos 5.2 shares the every-account check.